**Stale entries pile up in my preview dictionary**

*I remove previews when `agent.message` arrives, yet after interrupted turns in Claude Managed Agents my Python dict still holds leftovers. Where should those be dropped?*

Drop them on `span.model_request_end`. In Claude Managed Agents (beta), a turn that errors or is interrupted might never deliver the buffered `agent.message`, but `span.model_request_end` still arrives. Anything left in your map at that point belongs to a preview whose buffered event never came, and no more deltas will follow for it.

```python
case "span.model_request_end":
    for event_id in previews:
        print(f"closing preview for {event_id}")
    previews.clear()
```

The loop is the place to close each leftover preview in your display, and `previews.clear()` then empties the map. Do not treat that accumulated text as a final message.